A finance controller at a software company already pays Anthropic directly for the company's Claude Platform organization. Now a team wants to adopt an agent security platform that runs on Claude, and he would rather see that Claude usage on the Anthropic bill than have it arrive some other way.

Runlayer supports this through linked billing, which is in beta. Runlayer is an AI security and enablement platform powered by Claude. The condition is the one his company meets: Anthropic must bill the Claude Platform organization directly. When that holds, the customer links the organization in Runlayer. From then on, Anthropic bills the customer for the Claude usage that happens in Runlayer.